Priya built a Claude Code slash command for her own laptop, and strangers now want to install it. Before she publishes, she would like a short list to check it against.

One exists at the end of `marketplace-considerations.md`, a reference file in the command-development skill of the plugin-dev plugin (GitHub repository anthropics/claude-plugins-official). The file closes with a best practices summary for slash commands meant for marketplace distribution. It holds fifteen principles in three groups of five: Distribution Design, Marketplace Success and Quality Standards.

The file's reasoning is that distributed commands need more consideration than personal ones, since they must work across environments, handle diverse use cases and serve unknown users. Priya can open `plugins/plugin-dev/skills/command-development/references/marketplace-considerations.md` and compare her command with each group in turn.